**Matching three workloads to Claude models: a planning exercise set in mid-November 2025**

A logistics company ran three Claude workloads and wanted a model for each. All three still called Claude Sonnet 3.7, whose deprecation Anthropic had announced on October 28, 2025, so the team reviewed the two models that had launched that autumn.

| Workload | Main need | Choice |
|---|---|---|
| Live chat for drivers | Real-time replies | Claude Haiku 4.5 |
| Nightly tagging of delivery notes | High volume at controlled cost | Claude Haiku 4.5 |
| Agent that refactors routing code | Complex agent work and coding | Claude Sonnet 4.5 |

The first two rows followed the launch description of Claude Haiku 4.5. On October 15, 2025, Anthropic introduced it as its fastest and most intelligent Haiku model, with near-frontier performance, and named three good fits: real-time applications, high-volume processing, and cost-sensitive deployments that require strong reasoning.

The third row followed the September 29, 2025 launch of Claude Sonnet 4.5, which Anthropic called its best model for complex agents and coding, with the highest intelligence across most tasks.

One requirement complicated the second row. The tags fed a database, so the team wanted every response guaranteed to conform to a schema. Structured outputs provided that guarantee, but the beta released on November 14, 2025 covered only Claude Sonnet 4.5 and Claude Opus 4.1, and it was enabled with the beta header `structured-outputs-2025-11-13`. Claude Haiku 4.5 was not on the launch list. In mid-November the team therefore had to pick between Haiku 4.5 without the schema guarantee and Sonnet 4.5 with it. Support for Claude Haiku 4.5 in structured outputs arrived later, on December 4, 2025.